An agent built on the Claude API hands a task to a side-agent and waits about twelve minutes for the result. By then the default 5-minute cache lifetime for its prompt prefix has passed. Gaps of this size, longer than 5 minutes and shorter than an hour, also arise in long chats where a person is slow to answer. Claude prompt caching addresses them, at additional cost, with the 1-hour cache:

```json
"cache_control": {"type": "ephemeral", "ttl": "1h"}
```